Agent Skills in Claude Code should install packages only locally. Skills are packages of instructions and optional scripts that extend Claude, and global package installation by them is discouraged on this surface. The reason is that a global install can interfere with the user's computer. An author whose Skill needs an extra dependency in Claude Code should write the installation step so that it stays local.